# Anatomy of a session thread in Claude Managed Agents on Amazon Bedrock

In the beta Managed Agents API on Amazon Bedrock, List Session Threads describes each thread of a session as a JSON object. Anthropic's sample response shows one such object, and its fields fall into four groups.

The first group identifies the thread and its state. The object carries `"type": "session_thread"`, an `id` that begins with `sthr_`, and a `session_id` that begins with `sesn_`. Beside them sit `parent_thread_id`, which is null in the sample, and `status`, which reads `"idle"`. Three time fields complete the group: `created_at`, `updated_at` and `archived_at`, the last of which is also null in the sample.

The second group is the nested `agent` object, marked `"type": "agent"`. Its `id` starts with `agent_`, and it has a `name`, a `description`, a `system` prompt and a `version`. It also holds `model`, `tools`, `skills` and `mcp_servers`. The sample agent is named "Researcher", is at version 1, and has empty `skills` and `mcp_servers` arrays.

Timing figures form the third group. The `stats` object contains three numbers: `active_seconds`, `duration_seconds` and `startup_seconds`.

The last group, `usage`, records consumption. Token counts appear as `input_tokens`, `output_tokens` and `cache_read_input_tokens`, and a `cache_creation` object splits into `ephemeral_1h_input_tokens` and `ephemeral_5m_input_tokens`. The `server_tool_use` object counts `web_fetch_requests` and `web_search_requests`. There is an `active_seconds` field here too, so that name occurs under both `stats` and `usage`. Finally, `list_cost` pairs an `amount`, written as a string (`"2500"` in the sample), with a `currency` such as `"USD"`.